Claude Tag keeps one persistent session per Slack thread, and that session is shared with the channel. It has per-channel memory, plus workspace notes shared from public channels. It also supports standing work through routines and channel watching. The earlier Claude in Slack (Legacy) spawned a session for each request and had neither memory nor standing work.